The Update Session Resource endpoint of the Claude API (`POST /v1/sessions/{session_id}/resources/{resource_id}`, Managed Agents beta) lists three headers, each marked optional. `anthropic-version` takes a string, `anthropic-beta` takes an array of AnthropicBeta values, and `anthropic-workspace-id` takes a string. The example request for Claude Platform on AWS sends all three of them.